**Q: Max number of gateways in Claude Tag? And do authorization servers count separately?**

Five per organization, and they don't count separately. Claude Tag's federated agent access allows an organization at most 5 registered gateways, and the token endpoints of authorization servers are included in that total. An authorization server here is an OAuth 2.0 server you run that trades Claude's short-lived identity token for one of your access tokens, while a gateway is your own service verifying the identity token on every request.

Watch out for leftovers: removing a server from the **Authorization servers** table leaves its audience address registered as a gateway. To free that place in the limit, also click **Remove** in the address's row of the **Gateways** table.